The developer of a seed-library lending app wants a tiny Python skeleton to grow into real borrowing tools that Claude will call on a private machine. The quickstart for MCP tunnels, a Claude Platform research preview that connects Claude to a private MCP server, includes one named `hello_server.py`:

```python
from mcp.server import MCPServer

mcp = MCPServer("hello-server")


@mcp.tool()
def hello(name: str = "world") -> str:
    """Say hello to someone."""
    return f"Hello, {name}!"


if __name__ == "__main__":
    mcp.run(transport="streamable-http", host="0.0.0.0", port=9000, stateless_http=True)
```

The `@mcp.tool()` decorator marks `hello` as the server's tool. Port 9000 matches the proxy's route, `echo: http://hello-mcp:9000`. The `hello-mcp` container runs on `python:3.13-slim` and installs the `mcp` package at startup, just before launching the script:

```yaml
    command: sh -c "pip install --quiet mcp && python hello_server.py"
```